**Agents and people: who does what in defense**

Michael Moore's post for Anthropic, "Seven security projects for defenders to start now," assigns some work to AI agents and keeps other work with people.

| Area | What AI can take on | What people keep |
|---|---|---|
| Patching | Deduplicating and validating findings, writing missing tests, proposing fixes | Starting on low-risk systems, measuring how often fixes hold, widening scope as evidence supports it |
| Threat models | Flagging a new entry point, data flow, dependency, or trust boundary that the model doesn't cover, then drafting the update | Approval of the update by the change's author |
| A missing threat model | A draft from the Claude Security plugin (beta), which can read the code | Review of that draft |
| Incidents | Gathering evidence, building timelines, drafting updates | Major containment calls, disclosure, what customers are told |

The threat model supports more than code review. Together with a sandbox, it forms the one-time investment behind what the post calls the defender's loop, a repeating cycle of discovery, verification, triage, and patching. Moore recommends keeping one in each repository and updating it in the same pull request as any change that affects it.

During an incident, the split is settled by earlier decisions. Teams should document which containment actions run automatically, which the on-call responder can take alone, and which need escalation. Reversible steps, such as isolating a laptop or revoking a session, suit automation, while the business should decide about shutting down a revenue system beforehand and record the thresholds.

Using AI in a response has preconditions: confirm that it is approved for incident data, and apply for Defense Access in Anthropic's Cyber Verification Program. Teams should also prepare to lose their tools by arranging break-glass accounts, out-of-band communications, and offline runbooks and contact lists.